**Claude 3.5 Sonnet as judge: grading on substance**

Claude 3.5 Sonnet served as the judge model in the recorded end-to-end evaluation of the Claude Cookbook retrieval augmented generation guide (July 2, 2024), comparing each Generated Answer with a reference Correct Answer. It graded substance. Different wording and extra detail that did not contradict the reference were generally marked correct. Missing critical information or a contradiction was marked incorrect. For instance, it passed an answer giving status code 529 in less formal phrasing, and it failed one that omitted the required `index` field of a streaming event.